**What route() Prints and Returns**

`route()` is the Python routing function in the Claude Cookbook notebook "Basic workflows" (December 19, 2024), a sample rather than production code. For each ticket it prints the available routes (`['billing', 'technical', 'account', 'product']`), a "Routing Analysis" holding the selector LLM's reasoning, and the selected route. Its return value is the reply generated with the chosen specialist prompt. The helpers `llm_call` and `extract_xml` come from the notebook's `util` module, and `selector_prompt` asks for reasoning and a selection in XML tags.

```python
print(f"\nAvailable routes: {list(routes.keys())}")
# selector_prompt is built here
route_response = llm_call(selector_prompt)
reasoning = extract_xml(route_response, "reasoning")
route_key = extract_xml(route_response, "selection").strip().lower()

print("Routing Analysis:")
print(reasoning)
print(f"\nSelected route: {route_key}")

selected_prompt = routes[route_key]
return llm_call(f"{selected_prompt}\nInput: {input}")
```